A mobile developer named Tomás tries to pull in the custom commands stored in a subfolder of his project, and Claude Code answers with this line:

```text
packages/app couldn't be resolved to a real location, so its skills, commands, and agents weren't loaded. Check that it is a directory inside the working directory and try again.
```

He worries that Claude has lost access to the folder. It hasn't. The message comes from `/add-dir`, which for a subdirectory of the working directory only loads skills, commands, and agents. Claude Code couldn't resolve the directory to its real location, so none of its `.claude/` content was loaded. File access is unchanged.

To fix it, Tomás confirms that the path names a real directory inside the working directory, then runs `/add-dir` again.